**One conversation, five moves: a trace on Claude Haiku 5.5**

A travel-planning app calls Claude Haiku 5.5, a model with preserved thinking. The Claude API checks each replayed `thinking` block against the conversation that produced it. The conversation has five assistant turns with one thinking block each, labelled A to E.

**Move 1: the app sends B, C, D.** Accepted. The oldest run (A) and the newest run (E) were dropped, which leaves a contiguous window of the originals. Had there been a compaction block, "oldest" would mean the oldest after it, and adjacent blocks in a single turn would count as one.

**Move 2: from the full set, the app sends A, B, D, E.** C left a gap in the middle. D fails as the block after the gap, and E fails with it. Changing the order of the blocks fails in the same way.

**Move 3: after Move 1 the model produces F, and the app later puts E back.** F was produced while E was gone, so restoring E invalidates it. The app should have persisted the strip, sent the same stripped history on every later request, and left E out.

**Move 4: the user branches after C.** The branch replays the history unchanged up to the fork, so A, B and C stay valid. A new conversation built any other way cannot inherit the reasoning and starts from a summary.

**Move 5: a block from another user's trip appears in the history.** It fails as `kind=unrelated` / `pattern=foreign_prefix`. Searching for an edited turn finds nothing, because the fault is in session keying. The fix is to correct the key.